**Briefing: what the tres-erp-rule-suggestions skill asks before proposing rules**

This briefing is for people who will use the tres-erp-rule-suggestions skill in the TRES Finance plugin for Claude Code to set up ERP rules, which map crypto transactions to a chart of accounts. Step 4, titled "Discuss with User (Architecture First)", instructs Claude: "Do NOT propose rules yet." Expect five topics, in this order.

**Inventory strategy.** If cost basis is tracked `by_asset`, Claude goes through asset classes, grouping similar ones, and asks which inventory account each maps to. If it is tracked `by_wallet`, Claude does the same with wallets, grouped by purpose.

**Income/expense strategy.** Questions come by tag group. Claude may ask whether each deposit tag maps to its product liability account, or whether the clearing tags SWAP, BRIDGE and INTERNAL TRANSFER all go to Swap Clearing. Tags lacking an obvious account are flagged for clarification.

**Gain/loss and fees.** In `by_asset` mode the choice is global or per asset group; in `by_wallet` mode it is per wallet or per wallet group. You also choose between one generic fee account and one per chain.

**Ignore rules.** Claude lists noise candidates such as SPAM and IGNORED with their transaction counts and asks which to ignore.

**Missing coverage.** Gaps are flagged last, such as assets without inventory accounts and tags without matching chart of accounts entries.

The skill states its principle this way: "Align on each layer before proposing rules. Don't present rules with `?` placeholders — resolve unknowns first."